**How to hand the comparison to the titling-compare subagent**

Step 5, "Compare", of the estate-and-tax-brief skill in Anthropic's Claude for Financial Advisors plugin sets a household's estate plan against its accounts. The skill gives Claude this procedure.

1. **Build the "intended" side.** It holds the plan structure pulled from the estate platform in Step 2. Nothing from the estate platform's balance sheet belongs here, because the balance sheet records what is on file and not what the plan intends.

2. **Build the "actual" side.** It holds the account titling and beneficiary data from Step 4, together with every balance-sheet value that stands in for the custodian. Each value goes over as the system returned it, named with that system.

3. **Mark unreported beneficiaries as missing.** A beneficiary that no system reported is missing data, so it is never passed as "none". The account then returns "can't compare — actual" on its beneficiary. A gap becomes a flag only when a system that reports beneficiaries shows none on file.

4. **Dispatch in the foreground**, so that the result arrives inside the same turn:

```
Agent(claude-for-financial-advisors:titling-compare)
run_in_background: false
```

5. **Read what returns.** The subagent supplies the comparison table, the mismatches sorted into High, Medium and Low tiers, and the intended items with no matching account at all, which is how an unfunded trust shows up. It does not order items within a tier; Claude ranks them by dollar size and consequence in Step 6. It never calls a mismatch legally deficient or suggests a fix.

6. **Fall back when needed.** If the dispatch errors, is refused because the concurrent-subagent limit is reached, or hasn't come back by the time the turn would otherwise end, Claude runs the comparison by hand. The turn never ends with the comparison outstanding.